A crossword app has two Claude API features that share one bulky prompt: a hint button, where solvers watch for the first word, and a generator that writes a long themed-puzzle write-up, useful only when finished. The developer has time to slim the prompt and wonders which feature will feel it.

The answer turns on which wait matters. Every uncached input token adds to time to first token (TTFT), the delay before output begins, on every call that sends it. Hints are a first-token wait, so trimming their prompt is a latency lever.

The write-up is judged on whole-task time, and most of that usually goes to writing output. There, a shorter prompt mostly saves cost. The trim edits what the model sees, so the developer checks hint quality on an eval, a set of test clues, before keeping it.